**Q: How do I make Claude Mythos 5.2 call my lookup tool now? I've always forced it with `tool_choice`.**

Forcing is no longer accepted. The `tool_choice` values `any` and `tool` return a 400 error on Claude Mythos 5.2, and on Claude Fable 5.2 as well, even though Claude Opus 5 accepts both. Set `tool_choice` to `{type: "auto"}`, tell the model explicitly to use the lookup tool, and mark your tools `strict: true`. JSON outputs are the other replacement.

One exception applies. In an organization with customer-managed encryption keys, Claude Mythos 5.2 offers neither strict tool use nor JSON outputs. Such an organization keeps `auto` and the explicit instruction, and checks the tool input in its own code.